Priya maintains an open-source library whose code is split between Swift and C, and the project is organized as a Swift package. Before adding code intelligence to her Claude Code setup, she wants to know whether a tool will cope with that project layout and with the mix of languages. The Swift LSP plugin for Claude Code fits on both counts. It works with Swift Package Manager projects, and it provides cross-language support for Swift and C-based languages. The plugin does this by integrating SourceKit-LSP, Apple's language server for Swift, with Claude Code. A library like Priya's, built with Swift Package Manager and combining Swift with C code, therefore falls within what Swift LSP supports.